**When the skill list climbs into the hundreds**

A skill list in Claude Code that keeps growing during a session, possibly reaching hundreds of entries in a big repository, comes from launching at the repository root. From that starting point, Claude begins with the skills defined at the root and gains those belonging to subdirectories as it works in them. The starting directory determines skill scope, so a launch from a package such as `packages/api/` yields a different set.